The proposed fix for a date-window mismatch, Class 7 in the Claude for Manufacturing data-consolidate skill, is a choice left to the user. A date-window mismatch means two exports cover different date ranges, and the skill offers two ways forward: narrow the join to the overlapping window, or wait for the next export and re-run. Whichever the user picks, the skill tells Claude to state the overlapping window explicitly, because every total reported below it is scoped to that window.